When a server's set of prompt templates changes, a Model Context Protocol (MCP) client can hear about it and refresh its list. In the 2026-07-28 specification, the server announces the change with `notifications/prompts/list_changed`, and the client reacts with a new `prompts/list` call that returns the updated prompts. To be notified, the client first sends `subscriptions/listen` with `promptsListChanged: true`, which the server confirms with `notifications/subscriptions/acknowledged`. The exchange is optional and takes its name from the capability flag that the server declares, `listChanged`:

```json
{
  "capabilities": {
    "prompts": {
      "listChanged": true
    }
  }
}
```